TLS certificate checks on macOS rely on a system service that Claude Code's Bash sandbox blocks by default, so tools like `terraform`, `gh`, and `gcloud` can fail verification when sandboxed. The standard remedy runs the tool outside the sandbox, with your level of access, through a narrow entry such as `gh *` in `sandbox.excludedCommands`. Setups with a custom TLS proxy and certificate authority have a separate setting to consider, one that can open a path for data to leave via the certificate service. Its name is `sandbox.enableWeakerNetworkIsolation`.